**Spotting lost OpenTelemetry data or an invalid effort level**

When an OpenTelemetry exporter has no endpoint and its data would likely be lost, Claude Code says so in two places: `/status` and `claude doctor`. An invalid effort level in a Claude apps gateway policy is flagged when the gateway starts, through a warning about `maxEffortLevel`. Version 2.1.328 introduced both checks on November 19, 2026.